Sales and marketing teams that want what they know about a competitor on a single page can follow a fixed outline. It opens with a Header and a Quick Overview, moves through Their Pitch, Strengths, Weaknesses and Our Differentiators, then covers Objection Handling, Landmines to Set, Landmines to Defuse and Win/Loss Themes, and comes with advice on upkeep. This one-page reference is called a competitive battlecard, and the outline belongs to the competitive-brief skill in Anthropic's marketing plugin.